Dev owns a bike shop that sells, repairs and rents. His last report from a part-time helper listed nine observations, all given equal weight, and he finished it unsure which ones mattered. He would like a report that chooses for him.

In Anthropic's small-business plugin, the report-builder skill's output template limits the chat summary that Claude writes to three findings at most. A finding is one bullet under the summary's "What stands out" heading, naming a specific record or group and its number. The template gives its reason in one line: "A summary with nine bullets is a table with extra steps." For Dev, the summary holds up to three findings. The fuller detail sits in the XLSX workbook produced on the same run, which has a tab for each metric group and a tab of raw data.